**Troubleshooting Claude Code: `API Error: No response from API`**

*Symptom.* A turn ends with a message like this one:

```text
API Error: No response from API (waited 3m, then 10m on the retry). If a proxy or gateway on your network holds responses until they complete, raise API_TIMEOUT_MS or CLAUDE_STREAM_FIRST_BYTE_TIMEOUT_MS to wait longer.
```

*Cause.* Claude Code made a streaming request, and no response headers came back from the API before the first-byte deadline, which is the limit on how long Claude Code waits for a reply to begin. Claude Code does not sit through the whole `API_TIMEOUT_MS` request timeout. It aborts the request and, if its retry budget allows, sends it again. The error appears when the retry misses its deadline as well, and the durations in parentheses report each attempt's wait.

*Exception.* When `CLAUDE_CODE_RETRY_WATCHDOG` is set, the turn does not end here. Claude Code goes on retrying under its retry budget.

*Fixes:*

1. Send the message again. The conversation still holds your original prompt, so typing `try again` saves pasting a long one.
2. If the error comes back, investigate it as a network or proxy problem.
3. If a proxy or gateway on your network holds each response until it is complete, raise `API_TIMEOUT_MS`, which lengthens the retry's wait. On Amazon Bedrock, also raise `CLAUDE_STREAM_FIRST_BYTE_TIMEOUT_MS`.
4. If the first attempt regularly times out and the retry then goes through, raise `CLAUDE_STREAM_FIRST_BYTE_TIMEOUT_MS` so that the first attempt waits long enough too.